**Q: Can someone give me a copy-paste terminal recipe for `ant` on Claude Models on Google Cloud (Anthropic managed)? I'd rather not guess at the steps.**

There are three steps, assuming the latest `ant` CLI (1.43.0 or later): name the project and workspace, sign in to Google, and verify the result.

```bash
export ANTHROPIC_GOOGLE_CLOUD_PROJECT="my-project"
export ANTHROPIC_GOOGLE_CLOUD_WORKSPACE_ID="wrkspc_..."
gcloud auth application-default login
ant auth status
```

The last command should show `Google Cloud` as the active credential. If you prefer flags to variables, pass `--google-cloud-project` and `--google-cloud-workspace-id` instead. Skip `ant auth login`, which doesn't apply on this platform, where sign-in goes through `gcloud`. Leftover Anthropic settings such as `ANTHROPIC_API_KEY` or `ANTHROPIC_PROFILE` outrank the Google Cloud ones, so unset them beforehand.